A help-desk lead finds that ticket details posted by his team's Zoom Team Chat bot run together in one paragraph. He wants status, priority and owner lined up as labeled values, with a line beneath them before anything else follows.

Two layout components from the message card reference in the partner-built Zoom plugin, in Anthropic's knowledge-work-plugins repository, cover this. The `fields` component displays key-value pairs in columns; each pair is an object with a `key` and a `value`, listed in an `items` array. The `divider` component draws a horizontal line separator and is written with nothing but its type. In the card's `body` array they look like this:

```javascript
[
  {
    "type": "fields",
    "items": [
      { "key": "Status", "value": "Active" },
      { "key": "Priority", "value": "High" },
      { "key": "Assignee", "value": "John Doe" }
    ]
  },
  { "type": "divider" }
]
```